A florist's website suggests bouquet messages through a serverless function that uses the TypeScript SDK for the Claude API. The developer pages himself on any HTTP 401. After a redeploy drops the secret entirely, suggestions stop, yet no page arrives.

The Claude API takes a credential in the `x-api-key` or `Authorization` header. It answers 401 `authentication_error` when that credential is missing, when the API key has an invalid format, or when the key was revoked or deleted. The Python and TypeScript SDKs handle the missing case earlier: with no credential they fail before sending the request, so there is no 401 to catch.

His alert needs two triggers. The 401 check covers malformed, revoked and deleted keys, and a separate one covers the SDK's local failure. Setting `ANTHROPIC_API_KEY` in the function's environment restores the service.